**Rollback plan: is my normal Helm command enough to start the servers?**

*Self-hosted Claude Managed Agents on Kubernetes with server autoscaling. Our rollback procedure stops the servers, then runs the regular `helm upgrade`. A teammate says that won't work. Who's right?*

Your teammate is. When autoscaled servers have been stopped for an upgrade, a rollback or a restore, the server's usual `helm upgrade` command leaves them at zero replicas.

To start them, add these options to the command for a first run:

```bash
--set server.autoscaling.enabled=false --set server.replicas=2
```

They turn autoscaling off and set two replicas. If that run fails, keep both options when you retry. Once the servers are ready, run the command a second time without the options to turn autoscaling back on, and expect the server count to drop briefly to one.